# Comparison: `max_uses` versus a counter in your own code

The advisor tool (beta, `advisor_20260301`) in the Claude Messages API lets an executor model call a stronger advisor model, billed at the advisor's rates. Two mechanisms limit those calls, at different scales.

| | `max_uses` | Client-side counter |
| --- | --- | --- |
| Scope | One turn | The whole conversation |
| Enforced by | The API | Your application |
| At the limit | This and later calls in the turn return `max_uses_exceeded` | You remove the advisor from `tools` |

The counter is needed because the tool has no conversation-level cap. After removal the model cannot call the advisor in that request. Earlier `advisor_tool_result` blocks stay in the history and need no stripping. Neither mechanism relates to `prompt_too_long`, the other limit-driven error code, which reports a transcript larger than the advisor's context window.

Removal carries three conditions:

1. No advisor call may be pending.
2. Keep sending `advisor-tool-2026-03-01`. The API needs that header to accept the old advisor blocks, and it does nothing for thinking blocks.
3. Check for thinking blocks. Removal is an edit to `tools`, which invalidates them, and an executor model that runs the prefix check can then cause a 400 error. Set `thinking.block_binding.prefix_mismatch_behavior` to `"drop_block"` on that request and every later one, and the API drops those blocks. The setting is in beta:

```python
betas=["advisor-tool-2026-03-01", "thinking-binding-controls-2026-08-01"]
```

Lowering `max_uses` midway does not avoid the third condition. Changing `max_uses`, `model`, `max_tokens` or `caching` edits `tools` just as removal does. In Managed Agents, the advisor has no `max_uses` option.